A strategy director at a software company has been asked for a deck on her firm's rivals and wonders what order the work should follow, so that the final conclusions rest on something solid.

The competitive-analysis skill, part of the market-researcher plugin in Anthropic's anthropics/financial-services GitHub repository, gives Claude a fixed sequence for building competitive landscape decks. It runs from Step 0 to Step 9. Step 0 settles the industry-defining metrics, which come before anything else. Step 1 covers market context, Step 2 industry economics and Step 3 the target company profile. Step 4 maps competitors into groups, Step 5 chooses a positioning visualization and Step 6 takes a deep dive into each competitor. Step 7 compares them side by side, Step 8 adds strategic context such as M&A, and Step 9 closes with synthesis. Slides are built only after she approves an outline.